An administrator who wants every developer on the same Claude Code release channel, `"stable"` or `"latest"`, puts the choice in managed settings, which enforces it across the organization. Individuals and projects can make the same choice in user, project, or local settings, since all four kinds of file accept it. Installs made with Homebrew are the exception and disregard it. The key is `autoUpdatesChannel`:

```json
{
  "autoUpdatesChannel": "stable"
}
```